At Marcus's company, administrators limit which folders Claude Code sessions may use. Marcus, a firmware engineer, starts a job inside an approved folder on a remote build machine, quits the app and goes home. The next day, he sees that reads and edits failed after he left.

Marcus ran the job in a Claude Desktop SSH session, where Claude Code runs on the remote machine while Desktop runs on his computer. Such a task can often continue after a disconnect, but an organization's folder restrictions are an exception. When they are in place, Claude can fail to edit or read files while Desktop is disconnected.

For future jobs, Marcus should keep Claude Desktop connected to the remote machine until the task is done. If the old session now shows `Claude can’t edit files`, he needs to start a new session.